Picking up a Claude Managed Agents session after a broken connection or a fresh process start depends on knowing the state of every tool call. That knowledge can come from the events of the session itself, which a Python client reads as history when it starts. The pattern built on this approach is the reference custom tool loop. Recovery has a cost to plan for: any custom tool caught mid-run by the death of the process is executed once more, which is why repeating a tool must be harmless.